A consultant, Farid, sets up Claude agent sandboxes for one client on Google's Kubernetes service and another on Amazon's. He would like to reuse a single verification command, but the two platforms take different flags.

The check is `cma-dispatcher preflight`, run from his own machine after installing Claude Managed Agents self-hosted sandboxes with the `cma-sandboxes` Helm chart:

```sh
ANTHROPIC_ENVIRONMENT_KEY="$KEY" ANTHROPIC_ENVIRONMENT_ID="$ENV_ID" ANTHROPIC_BASE_URL="$BASE_URL" \
  cma-dispatcher preflight -namespace cma -skip-network-probe -claim-mode direct -api-version auto   # GKE
ANTHROPIC_ENVIRONMENT_KEY="$KEY" ANTHROPIC_ENVIRONMENT_ID="$ENV_ID" ANTHROPIC_BASE_URL="$BASE_URL" \
  cma-dispatcher preflight -namespace cma -skip-network-probe   # eks, generic
```

GKE adds `-claim-mode direct -api-version auto`, while `eks` and `generic` clusters use the shorter form. Both carry `-skip-network-probe`, which is needed until the network probe exists. On GKE the check also fails when the schema of the Agent Sandbox add-on is too old to store `networkPolicyManagement`, so Farid considers the add-on's schema when a GKE run fails.